An advisor wondering what a portfolio review might leave behind in the analytics platform has a short list to check: a saved copy of the current book and, if the advisor requested the comparison, a saved proposed book, neither written without the advisor's agreement. Proposals and models are not saved there, and the advisory-fee preference is left untouched. Those are the write limits of the portfolio-rebalance-review skill in Claude for Financial Advisors, Anthropic's plugin for Claude Cowork.